A houseplant-care app keeps each watering plan in a Rust struct with a species, an interval and a light level. To get plans from Claude in that shape, its author typed out a matching JSON description of the fields by hand. Last week she added a humidity field to the struct, forgot the JSON, and lost an afternoon finding the mismatch.

The Anthropic Rust SDK can derive that description, the JSON schema used for structured outputs, from her own types. The capability is optional and sits behind a Cargo feature, a switch that adds part of the crate to a build. Its name is `schemars`:

```bash
cargo add anthropic --features schemars
```

With the schema derived from the struct, she has one definition to edit. The Rust SDK is in beta, and its minor releases before version 1.0 can include breaking changes.